**To modify one Claude Tag bundle credential I'd expect a PATCH or PUT. What does the Python SDK really send, and what do I get back when I remove one?**

The update goes out as POST. In the Anthropic Python SDK's beta API, one credential has the path /v1/organizations/claude_tag/bundles/{bundle_id}/credentials/{credential_id}, and three methods on `client.beta.organization.claude_tag.bundles.credentials` use it:

| Method | HTTP verb | Returns |
|---|---|---|
| `retrieve(credential_id, *, bundle_id)` | GET | `BetaClaudeTagBundleCredential` |
| `update(credential_id, *, bundle_id, **params)` | POST | `BetaClaudeTagBundleCredential` |
| `delete(credential_id, *, bundle_id)` | DELETE | `BetaClaudeTagDeletedBundleCredential` |

Removal has its own return type: you receive a `BetaClaudeTagDeletedBundleCredential`, which differs from the type that reading and updating return.